**Odd result: I set `server_timeout_minutes` to 30, and Claude returned HTTP 200 a bit before the half hour with `stop_reason: "server_timeout"`. Is that a bug?**

That is expected behavior. With the Resumable Messages beta enabled (header `resumption-2026-10-08`), a request that reaches the server timeout, the time the API works on one request, ends in a 200 response with that stop reason. The stop sometimes comes earlier than the value you set.

Check whether the response has a resumption token. If it does, continue the turn the same way you resume a `max_tokens` stop.

Keep handling `timeout_error` responses as well. A request ends in one only when it has no new output or when the API can't stop it cleanly.